Ending a paid Claude subscription is its own procedure, described in the Claude Help Center article titled "How do I cancel my paid Claude subscription?". Deleting the app from an iOS device does not take its place. A user with an active paid subscription who uninstalls Claude for iOS still needs to follow those cancellation instructions, because removing the app triggers no automatic cancellation.